Testing an Agent Skill by model means asking a different question for each Claude model family the Skill will be used with:

- **Claude Haiku** (fast, economical): does the Skill provide enough guidance?
- **Claude Sonnet** (balanced): is the Skill clear and efficient?
- **Claude Opus** (powerful reasoning): does the Skill avoid over-explaining?

These checks exist because a Skill is an addition to a model, and its effectiveness depends on which model is reading the instructions.